An integrations developer at a logistics firm has given a Claude Managed Agents agent several tools that his team wrote. Some of them return links. He wants to confirm from Terraform which of those tools can supply links that the agent may then fetch.

The answer is in `client_tool_results`, part of the `anthropic_beta_agent` data source in the Anthropic Terraform provider (public beta). Its full path is:

```text
tools.agent_toolset_20260401.configs.web_fetch.url_sources.client_tool_results
```

This read-only attribute says which custom tools' results contribute URLs that may be fetched. If it comes back null, it was not set, and every custom tool's results are allowed. He should not read null as a restriction. Its nested attributes are `all`, `except`, `none` and `only`; `except` lists the tools whose results do not contribute, and `only` lists those whose results do.